**How do I pre-approve an MCP tool for a plugin command?**

Put the tool's full name in the `allowed-tools` array in the command's frontmatter, the block between `---` lines at the top of the Markdown file. The plugin-dev toolkit's guide to MCP (Model Context Protocol) tools in Claude Code plugins calls this pre-allowing and uses an Asana task command as its example, listing `"mcp__plugin_asana_asana__asana_create_task"` alone. When a command needs more than one tool, the names go in the same array with commas between them:

```markdown
---
allowed-tools: [
  "mcp__plugin_asana_asana__asana_create_task",
  "mcp__plugin_asana_asana__asana_search_tasks",
  "mcp__plugin_asana_asana__asana_get_project"
]
---
```

That frontmatter pre-allows three Asana tools: creating a task, searching tasks and getting a project.